**Q: I manage a store and I'm new to all this. I get what a shopping agent does for customers, but what would the "merchant agent" in Anthropic's commerce blueprint do for me?**

A: The merchant agent, built on Claude, supports the people running the store with answers based on their own data. You could ask "what should we discount to clear last season's inventory?" It can answer sales performance questions, such as what's selling and what isn't. It can track inventory and proactively flag problems, like an item about to sell out before a promotion starts. It can also recommend pricing and promotions from your store's own sales history, and draft marketing campaigns to move the products that need moving.